**Granting a whole GitHub organization to a Claude Tag Bundle**

One entry, `owner/*` in `repositories`, grants a Bundle a whole GitHub organization in the Claude Tag API (beta, Claude Enterprise only). That's relevant because a repository list can hold no more than 1000 entries when an update adds to it. A Bundle is also capped in the number of GitHub accounts it can hold access in, and in the number of repositories within one account. Going over any of these limits returns status `400` with `repository_limit_exceeded`.